**The thinking budget in the Anthropic PHP SDK: where it works, where it is deprecated, where it fails**

A thinking budget is a fixed number of tokens set aside for Claude's reasoning. In PHP it is written `thinking: ['type' => 'enabled', 'budgetTokens' => N]`. Whether that line is correct depends entirely on the model named in the request.

For models older than Claude 4.6, the budget is how extended thinking is requested. Two limits apply to `N`: it can be no smaller than 1024, and it must be strictly below `maxTokens`. With `maxTokens: 8000`, a budget of 2048 is valid, whereas 512 is too small and 8000 is too large.

```php
$message = $client->messages->create(
    model: $olderModelId, // a model older than Claude 4.6
    maxTokens: 8000,
    thinking: ['type' => 'enabled', 'budgetTokens' => 2048],
    messages: [['role' => 'user', 'content' => 'Plan a three-course menu']],
);
```

On Claude Opus 4.6 and Sonnet 4.6 the budget is deprecated. On Claude Fable and Mythos 5/5.1/5.2, Opus 4.7+ and Sonnet 5+ it has been removed, and a request that carries it receives a 400.

The replacement across all of those 4.6+ models is adaptive thinking, `thinking: ['type' => 'adaptive']`, the recommended mode, in which Claude works out dynamically when to think and for how long.

A developer who used the budget to tune depth has a different control on Claude Opus 5.6, Sonnet 5.6 and Opus 5.5: the effort in `outputConfig:`. Effort defaults to `medium` on those three models, a step that differs from Claude Opus 5 and its default of `high`.